A mid-conversation system message in the Claude Messages API is an entry in `messages` with `"role": "system"`, available on select models such as Claude Opus 5.6. When it carries content (`text`, `tool_addition`, or `tool_removal` blocks), it cannot be the first entry in the array. Instructions that hold from the beginning of the conversation go in the top-level `system` field, as in this request fragment:

```json
{
  "system": "Answer in French.",
  "messages": [
    {"role": "user", "content": "What is a prompt cache?"}
  ]
}
```